**`terraform import` for `anthropic_beta_bedrock_agent`**

`terraform import` is supported for `anthropic_beta_bedrock_agent`, the Anthropic Terraform provider's resource for a Managed Agents agent on Amazon Bedrock. The command takes the resource address followed by the agent ID of an agent that already exists. In the example below, the address is `anthropic_beta_bedrock_agent.example_beta_bedrock_agent` and `<agent_id>` stands for the real ID.

```shell
terraform import anthropic_beta_bedrock_agent.example_beta_bedrock_agent '<agent_id>'
```